**I've negotiated plenty of NDAs, and I assume /triage-nda accepts an employee non-solicit as normal so long as it's short. True?**

That is not its starting position. The triage-nda skill in Anthropic's Legal plugin holds that non-solicitation provisions do not belong in NDAs and are appropriate instead in employment agreements, M&A agreements or specific commercial agreements. Its redline approach is to delete the provision entirely. A short version appears only as a fallback: if the counterparty insists on keeping the provision, the skill limits it to targeted solicitation, not general recruitment, and sets a short term of 12 months. An embedded non-solicitation provision is also one of the conditions under which the skill classifies an NDA as RED, requiring full legal review.